To get richer, more detailed work from a current Claude model, such as Claude 4.6 or a later model, ask for that richness in the prompt. A prompt written for an earlier generation might say only "Create an analytics dashboard." A migrated version reads: "Create an analytics dashboard. Include as many relevant features and interactions as possible. Go beyond the basics to create a fully-featured implementation." The two added sentences request more quality and detail. Wording of this kind is known as a modifier, and it can improve what Claude produces.